**Q: I've done plenty of C++ threading. How does the Zoom plugin's raw video example start and stop its sending thread?**

It ties the thread to the SDK callbacks. In the Send Raw Video example for the Zoom Video SDK on Windows (in the Zoom plugin of Anthropic's knowledge-work-plugins repository), `onStartSend` sets a `std::atomic<bool>` flag named `m_sending` and launches a `std::thread` that runs the send loop. `onStopSend` clears the flag and joins the thread, and the destructor does the same. `onUninitialized` sets the stored `IZoomVideoSDKVideoSender` pointer, `m_sender`, to `nullptr`.

```cpp
// onStartSend
m_sending = true;
m_sendThread = std::thread(&VideoSource::SendLoop, this);

// onStopSend and the destructor
m_sending = false;
if (m_sendThread.joinable()) {
    m_sendThread.join();
}

// onUninitialized
m_sender = nullptr;
```